Requests to improve a Claude skill may come from users once they have tested it, and they frequently arrive immediately after use, while the context of the skill's performance is still fresh. A skill is a modular package of instructions and resources that extends what Claude can do. Handling these requests is iteration, the sixth and final step in the creation process that the skill-creator skill sets out in Anthropic's GitHub repository anthropics/financial-services.